# Choosing the Right Get User Profile Call for Your Platform

Get User Profile is a beta Claude API endpoint, `GET /v1/user_profiles/{user_profile_id}`, that fetches a user profile by ID so you can check what is stored for it. A user profile records an entity that your platform serves. The URL and the credentials depend on where you reach Claude, and the three examples below all send `anthropic-version: 2026-10-21`.

**If you call the Claude API directly,** use `api.anthropic.com` and pass your API key as a bearer token:

```bash
curl https://api.anthropic.com/v1/user_profiles/$USER_PROFILE_ID \
    -H 'anthropic-version: 2026-10-21' \
    -H "Authorization: Bearer $ANTHROPIC_API_KEY"
```

**If you use Claude Platform on AWS,** the host includes your region and curl signs the request with your AWS credentials. The call also sends a session token and a workspace ID:

```bash
curl https://aws-external-anthropic.$AWS_REGION.api.aws/v1/user_profiles/$USER_PROFILE_ID \
    -H 'anthropic-version: 2026-10-21' \
    --aws-sigv4 "aws:amz:$AWS_REGION:aws-external-anthropic" \
    --user "$AWS_ACCESS_KEY_ID:$AWS_SECRET_ACCESS_KEY" \
    -H "x-amz-security-token: $AWS_SESSION_TOKEN" \
    -H "anthropic-workspace-id: $ANTHROPIC_AWS_WORKSPACE_ID"
```

**If you use Google Cloud (Anthropic managed),** the host is `claude.googleapis.com`, your project goes in the path, and the bearer token comes from `gcloud`:

```bash
curl https://claude.googleapis.com/v1/projects/$ANTHROPIC_GOOGLE_CLOUD_PROJECT/locations/global/claudeOrganization/invoke/v1/user_profiles/$USER_PROFILE_ID \
    -H 'anthropic-version: 2026-10-21' \
    -H "Authorization: Bearer $(gcloud auth application-default print-access-token)"
```

All three URLs end in `/v1/user_profiles/` followed by the ID. What changes is the part before it and the credential: an Anthropic API key, an AWS signature with a session token, or a Google Cloud access token.